# Code review: bulk-adding telemetry destination workspaces on Claude Platform on AWS

The script under review loops over a file of workspace IDs and adds each one to the workspace list of a telemetry destination, the place that receives workspace spans.

```bash
while read -r WORKSPACE_ID; do
  curl https://aws-external-anthropic.$AWS_REGION.api.aws/v1/organizations/telemetry_destinations/$DESTINATION_ID/workspaces/$WORKSPACE_ID \
      -X POST \
      -H 'anthropic-version: 2026-10-21' \
      --aws-sigv4 "aws:amz:$AWS_REGION:aws-external-anthropic" \
      --user "$AWS_ACCESS_KEY_ID:$AWS_SECRET_ACCESS_KEY" \
      -H "x-amz-security-token: $AWS_SESSION_TOKEN" \
      -H "anthropic-workspace-id: $ANTHROPIC_AWS_WORKSPACE_ID"
done < workspaces.txt
```

**The request itself is approved.** It has the right shape for the Add a Telemetry Destination Workspace endpoint on Claude Platform on AWS: a POST to the regional `aws-external-anthropic` host, signed with SigV4 from the access key pair, carrying the session token in `x-amz-security-token` and an `anthropic-workspace-id` header. The workspace being added is the one in the URL path.

**Change requested: check the size of the input.** A destination's workspace list tops out at 1,000 workspaces. The loop reads the whole file without counting, so compare the total, including workspaces already listed, against that limit before starting.

**Change requested: filter archived workspaces.** The pull request says the file was exported some time ago. If a workspace has been archived since then and is not already on the destination's list, the endpoint can't add it. Remove those IDs first or report them separately.

**Change requested: fix the planned logging.** The pull request description proposes logging the `id` of each returned entry. A `TelemetryDestinationWorkspace` object has no such field. Log `telemetry_destination_id` and `workspace_id`, which identify the entry as a pair.